**Specific requests in Claude Code**

"Be specific with your requests" is one of Anthropic's tips for people beginning with Claude Code in the terminal. The advice contrasts a vague prompt, "fix the bug", with a detailed one:

```text
fix the login bug where users see a blank screen after entering wrong credentials
```

The detailed version names the area affected (login), the symptom (a blank screen) and the trigger (entering wrong credentials), none of which appear in the three-word prompt.